`configs/<profile>.json` is created by Claude's `ant` CLI the first time you sign in under a given profile, the name under which the CLI stores a sign-in. Its companion, `credentials/<profile>.json`, is where signing in writes credentials.

```bash
ant auth login --profile work
```

For a new profile called `work`, this command creates `configs/work.json` and writes the credentials to `credentials/work.json`.